**Isn't a skill just a saved prompt with a fancier name?**

They differ in scope and in how they load. In Claude Managed Agents (beta), a prompt is a conversation-level instruction for a one-off task, such as "summarize this file in five bullets." A skill is a reusable, filesystem-based resource holding workflows, context and best practices. It loads on demand, and the agent uses it automatically when it's relevant to the current task.

The practical gain is that you stop supplying the same guidance over and over across multiple conversations. A handy test: if an instruction matters only for today's request, write it in the prompt. If you'd otherwise repeat it in conversation after conversation, like a standard report format, package it as a skill.